`RUNBOOK.md` is the operations file that accompanies the `scribe` skill in the partner-built Zoom plugin for Claude, hosted in the anthropics/knowledge-work-plugins repository. The skill, which is a reference for Zoom AI Services Scribe transcription, describes the file as a "5-minute preflight and debugging checklist." It is linked under the skill's Operations heading and also appears as the tenth entry in the skill's quick links.